### What is `evaluated_permission` telling me?

*I printed a custom tool event from a Claude Managed Agents session (Python SDK, `client.beta`) and noticed this field. Can I ignore it?*

Don't ignore it, because it decides what your client does next. An `agent.custom_tool_use` event is the agent requesting a tool that your own code executes, and `evaluated_permission` carries the permission outcome for that call:

| Outcome | Your client's job |
|---|---|
| `"allow"` | Run the tool, then send a `user.custom_tool_result`. |
| `"ask"` | Get a decision and send a `user.tool_confirmation`. Run the tool and send its result only if the call was approved. |
| Denied | Do nothing. The server answers the call itself. |

Both reply types go out through `client.beta.sessions.events.send`. A client that runs every call regardless of this field would execute tools that were denied or never approved.